**Q: What settings show up for a Claude Tag Slack channel in the update response? I figured they'd all be plain strings.**

They aren't all strings. In the example response for the Claude API's beta Update Slack Channel endpoint (`POST /v1/organizations/claude_tag/slack_channels/{id}`), the `settings` object has six fields:

```json
"settings": {
  "enabled": true,
  "environment_id": "environment_id",
  "guest_policy": {
    "type": "allow"
  },
  "instructions": "instructions",
  "model": "model",
  "reply_mode": {
    "type": "automatic"
  }
}
```

`enabled` appears as a boolean, while `environment_id`, `instructions` and `model` appear as strings with placeholder values. `guest_policy` and `reply_mode` are objects with a `type` field, shown here as `"allow"` and `"automatic"`. Treat those two values as examples, and read `guest_policy.type` and `reply_mode.type` instead of expecting bare strings.